Checking `stop_reason` is the first step in reading a Claude API structured output, meaning a response held to a JSON schema. Parsing should go ahead at `end_turn`. The JSON then sits in the last `text` block of `content`. Values can appear in varying order, so each one is fetched by its key.

```python
import json

if response.stop_reason == "end_turn":
    text_blocks = [b for b in response.content if b.type == "text"]
    data = json.loads(text_blocks[-1].text)
    city = data["city"]  # by key, never by position
```